"Browser-verified evaluator" is a next-layer pattern in the README of anthropics/cwc-long-running-agents. It lets the evaluator, the separate subagent that grades a builder's work, open the running app itself instead of trusting the builder's screenshots. To set it up, add `@playwright/mcp` or Claude in Chrome to `tools:` in `agents/evaluator.md`.